Before every pipeline discussion, Dmitri exports a spreadsheet of prospects from Salesforce and posts screenshots in Slack. By the time the team argues about the numbers, someone has a follow-up question that the screenshot can't answer.

Claude Tag with a go-to-market connection removes the export step. A connection links a Slack channel to an outside tool, and the go-to-market kind covers systems such as HubSpot and Salesforce. With it, Claude reads CRM records like contacts, leads and deals. Dmitri, a marketing operations analyst, tags Claude in the channel where lead numbers get discussed:

```text
@Claude which leads from last month's webinar campaign still have no owner, and how long has each been waiting?
```

The result lands in that thread. To confirm that the channel can reach the CRM, he asks `@Claude what can you access from this channel?`. An admin can add the connection if the channel lacks it.